**Q: My repo sits under `/mnt/c/` so I can reach it from Windows, and I run Claude Code in WSL. I figured the location doesn't matter. Search keeps missing things, though. Related?**

It may well be. `/mnt/c/` is the Windows filesystem, so Claude Code running in WSL is reading across file systems. That carries disk read performance penalties, which may cause slow searches or fewer matches than expected.

If possible, move the project to the Linux filesystem under `/home/` and work on it there. When moving isn't an option, submit more specific searches that name directories or file types, or consider running Claude Code natively on Windows.